A technical director at a small architecture-visualization studio wants clients to join video meetings from inside a 3D walkthrough built in Unreal. Before assigning the work, she asks which configuration values the team has to collect.

The partner-built Zoom plugin in Anthropic's GitHub repository anthropics/knowledge-work-plugins answers this in its Unreal Meeting SDK environment variables reference. It names six variables for a Zoom Meeting SDK integration in Unreal:

```
ZOOM_SDK_KEY
ZOOM_SDK_SECRET
ZOOM_MEETING_NUMBER
ZOOM_MEETING_PASSWORD
ZOOM_ROLE
ZOOM_ZAK
```

Three of them are always required: the key, the secret and the role. The meeting number is needed to join or start a meeting, the password is conditional, and `ZOOM_ZAK`, the host authorization token, is needed for a host start. She can turn that list directly into the team's setup checklist.